The founder of a small candle business has never bought an online ad and has no advertiser login on any platform. She would like to study what bigger brands are running before she spends anything, but she assumes that research tools will ask her to link an account that she doesn't have.

With Ad Library by Markifact, a plugin for Claude made by Markifact, that step isn't required, going by its marketplace listing, which states: "No ad account connection needed." The plugin's ad-library skill searches public ad libraries through Markifact, such as the Meta Ad Library for Facebook and Instagram and the TikTok Ad Library. So, per Markifact's listing, she can add the plugin to Claude and research competitors' ads without first connecting an ad account.